`pc.list_indexes()`, `pc.describe_index()` and `pc.Index()` handle index setup in the February 2024 Claude Cookbook Python notebook "Retrieval-augmented generation using Pinecone", where `pc` is the Pinecone client. The first supplies existing index names, so creation happens only when the name is missing. The second reports whether the index is ready, and the third connects to it:

```python
import time

existing_indexes = [index_info["name"] for index_info in pc.list_indexes()]
if index_name not in existing_indexes:
    pc.create_index(index_name, dimension=1024, metric="dotproduct", spec=spec)
    while not pc.describe_index(index_name).status["ready"]:
        time.sleep(1)
index = pc.Index(index_name)
```